`tests/_alias_httpx.py` is a small early pytest plugin that lets `respx` and `pytest-httpx` see requests from `anthropic` Python SDK 1.x. It aliases `httpx` to `httpx2`, the fork the SDK uses, and the `-p` flag loads it ahead of those libraries and the test modules.

```python
# tests/_alias_httpx.py
import httpx2

httpx2.alias_httpx()
```

```toml
# pyproject.toml
[tool.pytest.ini_options]
addopts = "-p tests._alias_httpx"
pythonpath = ["."]
```